**I logged `event.type` on a Claude stream expecting `text_delta` and never saw it at the top level. What are the event names?**

A Claude Messages API stream uses six event types, and `text_delta` is not among them:

- `message_start`
- `content_block_start`
- `content_block_delta`
- `content_block_stop`
- `message_delta`
- `message_stop`

The three `message_*` events concern the whole message, and the three `content_block_*` events concern one block of content, such as text or a tool call. The name you were looking for sits one level down, as the type of the delta inside a `content_block_delta` event. In the TypeScript SDK, with `stream` from `client.messages.stream()`:

```typescript
for await (const event of stream) {
  if (event.type === "content_block_delta" && event.delta.type === "text_delta") {
    process.stdout.write(event.delta.text);
  }
}
```